**Denying an app for CLI computer use**

If you want an app denied while Claude operates your Mac from the Claude Code CLI, make the change in the Desktop app. Starting with Claude Code v2.1.339, the CLI's computer use feature takes its denied list from there. Open Settings in Desktop and set the app under **Denied apps**. To confirm that your CLI release is recent enough, run `claude --version`. Team and Enterprise plans have computer use in public beta, while Pro, Max, and Ultra plans include it.